People who use screen readers need a chart's content in a form other than the picture. Alt text stating the key finding, a data table placed alongside the visualization as an alternative, and semantic titles and labels all serve that need. These three measures make up the screen-reader guidance that Claude follows under the data-visualization skill of the Data Analyst plugin in Anthropic's knowledge-work-plugins repository.